Autocomplete offers two nearly identical class names to the developer of a school-district budgeting tool: `CodeExecutionTool20260120` and `CodeExecutionTool20260521`. One part of the product should draw on a packaged skill to produce a downloadable file. Another should let Claude call the district's ledger-lookup tool from code that it runs. She needs to know which class goes where.

The Claude API C# SDK dates its code execution tool classes, and each of these features has its own pairing. The file-producing part is Agent Skills, which uses `CodeExecutionTool20260521` together with a `ContainerParams` that lists the skills. The ledger part is programmatic tool calling, which uses `CodeExecutionTool20260120` with `ToolResultBlockParam` and `ContentBlockParam`.

Neither feature is beta. Both requests go through `client.Messages.*` and are built from the `Anthropic.Models.Messages` namespace.